**We haven't signed up for Customer.io yet, but I'd like to try it with Claude. I assume I have to go make an account separately before I can add the connector, right?**

No, a separate sign-up beforehand isn't needed. The Customer.io connector's listing in the Claude marketplace tells people who are new to Customer.io: "Create your account while you connect." You can therefore make your Customer.io account as part of connecting the connector to Claude. The connection uses OAuth and gives Claude read, write, and delete access to Customer.io accounts and workspaces, where it can create automations, segments, and emails, analyze campaign performance, and manage customer data.